Analysts on Hiro's team keep asking questions about the same set of deal documents. Each time, a search goes back through the raw files, and afterwards someone asks where a given fact came from.

The Managed Agents: Knowledge Wiki quickstart addresses both problems. Built with Claude Managed Agents and published in Anthropic's claude-quickstarts repository, it first distills the documents once into a versioned knowledge wiki kept in a memory store. Repeated analyst questions are then answered from that wiki.

According to the claude-quickstarts README, the answers carry provenance on every fact, meaning a record of where the fact originated, and they come at a lower per-question cost than raw-document search. The cost comparison is the README's own claim about the project.